**Security review question: with Workload Identity Federation from AWS to the Claude API, who exactly can get an Anthropic token if the rule wildcards the role name?**

Potentially a lot of principals. A Workload Identity Federation (WIF) rule decides which AWS-signed identity tokens can be exchanged for a Claude API token, and its `match` block sets that boundary. With `subject_prefix: "arn:aws:iam::123456789012:role/*"`, every IAM role in account `123456789012` matches. Whoever can assume any one of those roles can obtain a federated Anthropic token, whether or not that role has anything to do with Claude. For the review, check that each rule's `match` block is locked to the narrowest scope that still fits the workload it was written for, which for an IAM role means naming that role's full ARN.